**Inspecting a subagent launch in Claude Code**

Before Claude Code hands a task to a subagent, a PreToolUse hook can read what is being delegated and to whom. The task text comes as `prompt`, with a brief summary in `description`. The kind of specialized agent, such as `"Explore"`, comes as `subagent_type`. If the call overrides the default model, an alias such as `"sonnet"` appears in `model`, a field that is optional. The tool whose `tool_input` holds these values is `Agent`. This call keeps the default model:

```json
"tool_input": {
  "prompt": "Find all API endpoints",
  "description": "Find API endpoints",
  "subagent_type": "Explore"
}
```